**Q: Does `${CLAUDE_PLUGIN_ROOT}` also work inside my plugin's shell scripts? I assumed it's a real environment variable there.**

It is. The plugin-structure skill in Anthropic's plugin-dev plugin shows this path variable in three places in a Claude Code plugin. The first is manifest JSON fields for hooks and MCP servers:

```json
"command": "${CLAUDE_PLUGIN_ROOT}/scripts/tool.sh"
```

The second is component files, meaning commands, agents and skills:

```markdown
Reference scripts at: ${CLAUDE_PLUGIN_ROOT}/scripts/helper.py
```

The third is the case you asked about. In executed scripts it is available as an environment variable, so a script can load another file from the plugin:

```bash
#!/bin/bash
# ${CLAUDE_PLUGIN_ROOT} available as environment variable
source "${CLAUDE_PLUGIN_ROOT}/lib/common.sh"
```